**Rate-limiting MCP traffic by tenant without trusting unchecked headers**

A gateway that rate-limits or routes MCP requests by a tenant header relies on that header having been compared with the request body. Under an older protocol version, or with no version stated, the value may be unvalidated, and the recommended response is to reject the request rather than trust it. The gateway decides by reading `MCP-Protocol-Version`, a SHOULD-level check that SEP-2243 (Model Context Protocol, Streamable HTTP transport, created 2026-02-04) sets for intermediaries enforcing policy on mirrored headers. That Final proposal defers to the current specification for later changes.